Free-text `metadata.user_id` is the most that separates one end customer's Claude API requests from another's on a platform that has no user profiles. End customers are those who use Claude through the platform, and a user profile is the record that lets Anthropic tell their requests apart. Without such profiles, all of the requests arrive under the platform's organization. Because Anthropic runs automated safety classifiers over API traffic, one end customer can then set off an enforcement action that applies to the entire organization.